**Q: My request handler creates a fresh agent and then a session every time a ticket arrives in Claude Managed Agents. That's required, right?**

Only the session needs to be new for each ticket. In Claude Managed Agents (beta), an agent is the definition of the model, system prompt, tools, MCP servers and skills. You create it once and reference it by ID across sessions, so agent creation can move out of the handler.

The order of setup still matters. A session references both an agent and an environment, which is the configuration for where it runs (a cloud sandbox or a self-hosted sandbox). Both have to exist before the session starts. Your handler then launches a session with the stored agent ID and the environment configuration, and sends the ticket as a user event.